A game studio is prototyping an automated playtest reporter on a beta part of the Claude API. Their shell scripts use `curl`, and a developer keeps a sticky note with the header value that each beta call requires. Twice this week a script went out with a typo in it.

Beta calls rely on the `anthropic-beta` request header, and the Anthropic CLI, `ant`, can fill it in. Subcommands that carry the `beta:` prefix set the right `anthropic-beta` header automatically. One subcommand with this shape is `ant beta:worker`.

For the studio, the change is to rewrite the `curl` lines as `ant` commands and use the `beta:`-prefixed subcommand for each beta call. The header value then comes from the CLI, and the scripts no longer carry a hand-typed copy of it.